"The layout is confusing" was the whole of the feedback that Hana, a freelance web designer, got from her last reviewer. She could not act on it, and she wonders whether a review from Claude would be just as vague.

The design-critique skill in Anthropic's Design plugin (repository anthropics/knowledge-work-plugins) sets five principles for how Claude should give feedback. It should be specific: "The CTA competes with the navigation", where CTA means the call to action, rather than "the layout is confusing". It should explain why, by connecting the feedback to design principles or user needs. It should suggest alternatives, proposing solutions instead of only identifying problems. It should acknowledge what works, because good feedback includes positive observations. Finally, it should match the stage, since early exploration gets different feedback than final polish.

The sentence Hana received is the skill's own example of what to avoid.